**A pie chart full of placeholders**

Bartholomew runs developer experience for an insurance software vendor. His breakdown of Claude Code cost by agent and tool is dominated by slices reading "custom" and "third-party", which tells him nothing about which in-house helper is costly.

Those words are placeholders. On Claude Code's OpenTelemetry cost counter, `claude_code.cost.usage`, five attributes can swap a real name for `"custom"` or `"third-party"`: `agent.name`, `skill.name`, `plugin.name`, `mcp_server.name`, and `mcp_tool.name`. They identify the subagent type, active skill, owning plugin, and the MCP server and tool tied to a request.

One variable makes all five carry the real names:

```bash
export OTEL_LOG_TOOL_DETAILS=1
```

The setting does not extend to `marketplace.name`, which is emitted only for official-marketplace plugins even when the variable is set.